**Q: Is there a ready-made starting point for a code review agent in Anthropic's plugin-dev plugin, and what triggers does it use?**

There is one in the template library of the triggering guide that belongs to plugin-dev's agent-development skill. The template is for reviewing code for adherence to project guidelines and best practices, and its agent body has three scenarios: a review the user requests after a feature lands, a proactive self-review of new code, and a check before a pull request.

```markdown
## When to invoke

- **User-requested review after a feature lands.** The user has implemented a feature and asks whether the result looks good. Review the recent diff and report findings.
- **Proactive review of newly-written code.** The assistant has just authored new code in response to a user request. Run a self-review before declaring the task done.
- **Pre-PR sanity check.** The user signals readiness to open a pull request. Review the full diff first.
```